**UI control methods and `reRender` (Zoom Meeting SDK Web Client View)**

`ZoomMtg.showMeetingHeader`, `ZoomMtg.showInviteFunction`, `ZoomMtg.showJoinAudioFunction` and `ZoomMtg.showCalloutFunction` show or hide parts of the full-page interface in the Zoom Meeting SDK Web Client View: the meeting header, the invite button, the join audio button and the callout button. Each takes `show: true` to display the element or `false` to hide it. `ZoomMtg.reRender` re-renders the UI with new options, for example a different `lang`.

```javascript
ZoomMtg.showMeetingHeader({ show: true });
ZoomMtg.showInviteFunction({ show: true });
ZoomMtg.showJoinAudioFunction({ show: true });
ZoomMtg.showCalloutFunction({ show: true });
ZoomMtg.reRender({ lang: 'de-DE' });
```